**If I tell Claude to move my hotel dates through the Tineo plugin, it rebooks the room and bills my card, correct?**

That is mistaken. Changes made through the Tineo plugin update only your itinerary in Tineo, the travel-planning service. They do not book, cancel or change reservations with travel providers, and they do not charge your card. Moving the hotel dates edits the Tineo entry while the hotel's own reservation stays as it was.

With Tineo connected, Claude can create trips, add or edit itinerary items, invite travel companions and assign travelers to individual plans, such as putting two of four friends on a particular activity. A Tineo account is required for all of this.